**Q: How would Claude erase a single stale line from a memory file? `delete` seems to take out the whole file.**

Right, `delete` removes a file or directory. To cut text from inside a file, the Claude API memory tool (`memory_20250818`) uses `str_replace` with `new_str` left out:

```json
{
  "command": "str_replace",
  "path": "/memories/todo.txt",
  "old_str": "- Book the demo room\n"
}
```

The `old_str` text is removed and nothing takes its place. Your application's handler therefore has to accept the missing field. In Python, with `cmd` as the `tool_use` block's `input`:

```python
replacement = cmd.get("new_str", "")
```

The usual matching rules still apply: if `old_str` is not found verbatim, or appears several times, make no replacement and return the matching error message.